A pull request can move through review, fixes, and an approval decision by way of three Anthropic components: the generally available Code Review, plus two agents that launched in beta on November 23, 2026, PR Steward and Claude Approvals. Because the system relies on AI, Anthropic warns that bugs, security vulnerabilities, or other issues may go undetected. The combined product that these three components make up is Claude Ship.